`search_nodes`, `get_node_types` and `get_suggested_nodes` are the three node tools in the n8n plugin for Claude, a marketplace plugin described as "Access and run your n8n workflows". As their names indicate, the first searches n8n nodes, the second gets node types and the third gets suggested nodes.

```
search_nodes
get_node_types
get_suggested_nodes
```